A structural-engineering study aid has been using threshold compaction with its own summarization wording. It runs on a model with preserved thinking, and the developer notices that working done inside `thinking` blocks never informs the summaries. That matches how threshold compaction behaves on such models: with custom instructions, it leaves earlier thinking out.

On-demand compaction (Claude API beta `compact-2026-09-04`, requested with `"compaction": {"type": "summarize"}`) differs on this point. Its summarizer reads the entire conversation, including earlier thinking, whether the request supplies custom `instructions` or relies on the server's prompt. The study aid can therefore keep tailored wording, such as a request to retain load assumptions, without hiding the reasoning from the summarizer.

Custom `instructions` replace the server's prompt whole, so they should also ask for text only and no tool call.